`GET /v1/user_profiles`, the beta List User Profiles endpoint of the Claude API, can be called with curl against `https://api.anthropic.com`. The command below sends the `anthropic-version` header with the value `2026-10-21` and passes the API key from the `ANTHROPIC_API_KEY` environment variable as a bearer token. It returns the first page of the organization's profiles, newest first.

```bash
curl https://api.anthropic.com/v1/user_profiles \
    -H 'anthropic-version: 2026-10-21' \
    -H "Authorization: Bearer $ANTHROPIC_API_KEY"
```